**Splitting cache writes by lifetime**

Diego manages a coding assistant that caches some prompt parts briefly and others for longer. He wants to chart how many tokens go into each kind of cache entry, but the single cache-creation total he logs lumps them together.

The Claude Messages API gives the split in `usage.cache_creation`, a breakdown of cached tokens by TTL (time to live, the lifetime of the entry). `ephemeral_5m_input_tokens` is the number of input tokens used to create the 5 minute cache entry, and `ephemeral_1h_input_tokens` is the number used to create the 1 hour cache entry.

```json
{"usage": {"cache_creation": {"ephemeral_5m_input_tokens": 900, "ephemeral_1h_input_tokens": 7500}}}
```

Each field defaults to 0, so Diego can plot both as separate series. The `cache_creation` value is an object or null, and his logger should check for null before reading the inner fields.